**One Claude project, two cost centers. Can I tag it with both?**

Not under the same tag. In Claude Enterprise project tags (beta), each tag holds one value per project, so a project's spend can't be split across two values of `cost_center`.

A project can carry more than one tag, though, up to 16, as long as they are separate tags. You could give it a `cost_center` value and a `client_matter` value, then go to Organization settings > Usage > Spend by project and pick either tag in the "Group by" menu. That gives you different ways to group the project's spend. Splitting spend across tags isn't included in the beta.